**Does self-hosted Claude Managed Agents pick a grant type for the gateway token exchange on its own, or is that on me?**

You supply it. An exchange, where the server swaps the callback's signed assertion for an OAuth token, requires both `inference.credentials.exchange.token_url` and `inference.credentials.exchange.grant_type`, and neither has a default.

```yaml
inference:
  credentials:
    supplier: oauth_exchange
    exchange:
      token_url: "https://idp.example.com/oauth/token"
      grant_type: "urn:ietf:params:oauth:grant-type:jwt-bearer"
      scope: "models.read models.invoke"
```

The `scope` line is optional and lists scopes separated by spaces (the two shown are illustrative). The server encodes the request as `form` by default. Set `exchange.encoding` to `multipart` if your endpoint wants that. The required `assertion` settings aren't shown here.